An IT team that wants one parent organization over its company's Claude organizations begins at admin.claude.com, where an admin starts setup. The feature being set up there is centralized management, which Anthropic has made generally available on Enterprise plans on the web. Its intended audience, according to the Claude changelog, is IT and admins.